Tenants write to a property manager's maintenance address all day, and he wants each message to become a repair ticket without someone retyping it. Anyone can write to that address, so the incoming mail is untrusted. The skill for this job is `agent-email-inbox`, one of five in the Resend plugin in the Claude plugin marketplace. Its description says to use it when building any system where email content triggers actions. The examples it names are AI agent inboxes, automated support handlers, email-to-task pipelines, and any workflow processing untrusted inbound email. A maintenance message that turns into a ticket is an email-to-task pipeline, and it handles mail from outside senders, so the project fits on two counts. His developer gets the skill by adding the Resend plugin to Claude from its marketplace page.